A library consortium's developer sees good numbers after moving the renewals helper into the main assistant. She wants to remove the leftover code but wonders if that means paying for another round of tests. Under Anthropic's single-agent-loop-kit it does not. In the kit's fold step, where a subagent becomes a skill and tools, the agent doing the work only recommends an outcome, and the person makes the call. When the fold holds, the recommendation is to keep it. Once the person agrees, the subagent and its prompt are deleted. No new eval run is needed, because the subagent's route left the router when the fold was wired in, so the deletion removes code no model could reach. Until that agreement, the kit keeps the subagent's code and prompt in the repo, unused, and the variant scored is already the system that would be kept.